# Help desk replies: members asking about blocked or flagged Skills

These canned answers suit an IT help desk in a Claude Enterprise organization that has turned on automated security scanning for custom Agent Skills (packages of instructions and optional scripts for Claude). The feature covers claude.ai and Claude Cowork, not the Claude API.

**"I uploaded a Skill a moment ago and can't use it."**
The scan may not have completed. A Skill is blocked from use while its scan is unfinished, the same as one that failed, so being blocked doesn't by itself mean a failure.

**"My Skill shows a caution notice. Is it disabled?"**
No. It passed the scan with a warning. Skills with that result remain usable, with the notice in front of them.

**"The scan failed. Can you let it through?"**
A failed scan blocks the Skill. Some failed Skills can be allowed, and two groups of people can do that: organization owners, and members with a custom role that can manage **Libraries**. We will route your request to one of them. Not every failed Skill is guaranteed to be eligible.

**"Where is this controlled?"**
The setting is **Plugin security scanning**. It is in claude.ai under **Organization settings**, on the **Policy settings** page: https://claude.ai/admin-settings/plugins/policy.

**"Will this hold up Skills that my team deploys through the Claude API?"**
No. Scanning doesn't cover the Claude API, so those Skills get no scan result at all, and they depend on manual review and version pinning.